An administrator on Claude Platform who wants a script to read the rate limits set for an organization can retrieve them programmatically. The same holds for the limits configured on that organization's workspaces. The interface that answers these queries has been available since April 24, 2026, and is called the Rate Limits API.